**Does `BetaComplianceReviewMessageContent` come in several variants that I have to branch on?**

It has just one listed variant. In Anthropic's beta Compliance review API, `BetaComplianceReviewMessageContent` represents the stored copy of one call, and its definition is:

```
BetaComplianceReviewMessageContent = BetaComplianceReviewCreateMessageContent
```

That makes `BetaComplianceReviewCreateMessageContent` the only form given for it. The type belongs to the review part of the Compliance API, where you can fetch a message that Anthropic flagged for your organization to review, including its request and response. A separate type, `BetaComplianceReviewContentUnavailableReason`, explains why a message's content isn't returned, and that one does have two variants.